**Q: I have a large pile of documents and want retrieval-augmented generation (RAG) over all of them with Claude. Is there a worked example I can copy from?**

Yes. The Claude Cookbook recipe "Multi-document agents," written by Ravi Theja and published March 2, 2024, is a Python notebook for this situation. It combines LlamaIndex with Claude and applies what it calls the DocumentAgents concept. Each document gets its own ReAct agent, an agent that alternates between a thought, a tool action and an observation until it can answer. Above those agents sits a top-level retriever whose job is to choose which document agent handles an incoming query. The example collection is five Wikipedia city pages, so it ends up with five agents and one retriever that routes among them.